# Role review: proposed "Platform tooling" custom role (Claude Enterprise)

**Proposal.** This custom role is a permission set for members of our Claude Enterprise plan organization whose role is "Custom." It grants Claude Code, Claude Code dynamic workflows, Create skills, and Share skills with the full organization. The team writes internal skills and plugins and does security cleanup.

**Comment 1: security work is not covered.** The Claude Code capability gives access to Claude Code. Finding and fixing security vulnerabilities in code with Claude falls under a different capability, Claude Security, which the draft omits. Please add it, along with Claude Code cloud sessions, because members without cloud sessions can't start fixes in Claude Security.

**Comment 2: Fast mode is its own grant.** The team asked for faster model options for Claude Code. That access comes from the Fast mode capability.

**Comment 3: confirm dynamic workflows.** With these, Claude runs large engineering tasks like migrations, audits, and codebase-wide bug hunts end to end in a single session. A run may last hours and uses more tokens than a typical session. The planned audits justify it, but the whole team should know about the token use.

**Comment 4: the sharing scope looks wrong.** Share skills with the full organization sends skills to everyone at once. The team described sharing with two groups and a few individuals, which matches Share skills and plugins with groups and Share skills and plugins with org members. Those two also cover plugins.

**Comment 5: add scanning.** Create skills lets members create or upload custom skills. Skill and plugin security scanning would let them scan skills and plugins on upload to catch possible security concerns.